**Q: `credential_host_in_use` on a Claude Tag Bundle. Meaning?**

Your new credential overlaps with a read-only one. In the beta Claude Tag API, `POST /v1/organizations/claude_tag/bundles/{bundle_id}/credentials` returns HTTP 409 with `credential_host_in_use` in `error.details.error_code` when the request's `allowed_hosts`, the list of hosts that the secret is sent to, covers a host that a read-only credential of the same Bundle also covers. A read-only credential has `read_only` set to true: the API cannot update or delete it, and a person changes it in claude.ai. Check wildcard entries as well, since `*.` followed by a domain covers the hosts under that domain, though not the domain itself.